Calling `client.files.upload(file=...)` uploads a file with the Anthropic Python SDK. The `file` value can be a `PathLike` object such as `pathlib.Path`, a `BinaryIO` file-like object, or a `(filename, content, content_type)` tuple, which suits raw bytes. On the async client the interface is exactly the same, and the contents of a `PathLike` are read asynchronously automatically.

```python
from pathlib import Path
from anthropic import Anthropic

client = Anthropic()
client.files.upload(file=Path("/path/to/file"))
client.files.upload(file=("file.txt", b"my bytes", "text/plain"))
```